The `requests` argument of `client.messages.batches.create`, in the Claude API Python SDK, is a list describing every PDF request in a Message Batches API batch. Each entry has two keys. `custom_id` is a label for that request, such as "my-first-request". `params` is an object with `model`, `max_tokens` and `messages`. Here `pdf_data` is the PDF as a base64 string.

```python
import anthropic
import base64

with open("document.pdf", "rb") as f:
    pdf_data = base64.standard_b64encode(f.read()).decode("utf-8")

client = anthropic.Anthropic()
message_batch = client.messages.batches.create(
    requests=[
        {
            "custom_id": "my-first-request",
            "params": {
                "model": "claude-opus-5-6",
                "max_tokens": 1024,
                "messages": [
                    {
                        "role": "user",
                        "content": [
                            {
                                "type": "document",
                                "source": {
                                    "type": "base64",
                                    "media_type": "application/pdf",
                                    "data": pdf_data,
                                },
                            },
                            {"type": "text", "text": "What do the charts in this report show?"},
                        ],
                    }
                ],
            },
        },
    ]
)
```